**The `claude_tag_user_ids[]` filter in Get Cost By Dimension**

`claude_tag_user_ids[]` restricts the Claude API's beta endpoint `GET /v1/organizations/analytics/cost` to Claude Tag (Claude in Slack) usage attributed to specific Slack users. Entries are Slack user IDs such as `U0123ABCDEF`, not claude.ai user IDs. Two kinds of usage never match: usage that is not Claude Tag, and Claude Tag usage that is not attributed to a single user.

```
GET /v1/organizations/analytics/cost?starting_at=2026-03-01T00:00:00Z&claude_tag_user_ids[]=U0123ABCDEF
```